Subject Alternative Name entries on a server certificate that you issue for a Claude Enterprise MCP tunnel can take one of two forms. The first lists a DNS name for each route's hostname. The second uses the wildcard `*.<your-tunnel-domain>`, where the placeholder stands for your tunnel's domain, and it covers all routes. Either form meets the requirement, which applies only when you issue the server certificate.